The `custom-connector` skill in Claude for Manufacturing uses a seven-tier access ladder, a ranked list of ways to reach a plant system, and works down it in order:

1. Vendor MCP
2. Community MCP
3. A scoped API wrapper
4. A read-only database view
5. A Zapier bridge
6. Screen automation, as a last resort
7. A scheduled export contract

The skill stops at the highest rung that actually works, so lower options come into play only when the ones above them do not work for that system.